**Q: I've been using eRank for my Etsy research and have an export full of phrases. Am I right that Keyword Research for Etsy can bring those into a saved list?**

You are right. The Keyword Research for Etsy plugin in the Claude marketplace has a skill named `keep-keyword-list`, which works on the seller's own Etsy keyword list in MakeBox. It can save to that list, show it, or clean it up, and what it handles includes phrases pasted from an eRank export. The skill's description names importing an eRank CSV as one of the situations it is meant for, together with a seller wanting to save keywords or to see the keywords already saved.